# Comparing the three ways out of a stranded turn

A report generator built on Resumable Messages (a Claude Platform beta) is halfway through a long answer, and it holds no resumption token that still works for the latest response. Two cases are settled before any comparison. A full context window means shortening the conversation and starting again. A stop reason of `end_turn` or `tool_use` is handled by its own steps. Every other case leaves three choices.

| | Retry | Start again | Ask Claude to continue |
| --- | --- | --- | --- |
| What you send | An earlier resuming request, with that request's token and blocks | The request with no token and none of the turn's blocks | The complete blocks, followed by a `user` message |
| What you give up | The responses that came after that request | The whole turn, whose output you clear from the display | The incomplete block, unless you copy its text |
| Condition | The earlier token hasn't expired | None beyond dropping the token and blocks | The turn is prepared first |

Retrying rewinds to an earlier point in the turn. It needs an earlier resuming request, and server tools can run a second time.

Starting again throws away the most work, and it is the option that a full context window forces.

Asking Claude to continue keeps the finished blocks. The block that was cut off is invisible to Claude, so if the report stopped in the middle of a paragraph, copy that partial text into a `text` block and place it last in the `assistant` message.